An agent planning a conference on the Claude API is told at the start that the venue needs wheelchair access. After compaction replaces its older messages with a summary, it suggests a venue without access. Its saved notes cover the budget but say nothing about access, so the requirement is gone: it was neither summarized nor saved. The fix is to instruct Claude about what to store, such as by putting "Save each rule and decision for this task in memory." in the system prompt. The memory tool returns nothing beyond what was written to it.